On Friday evening, a support lead at a software company uploaded a quick fix to the team's troubleshooting instructions for Claude without going through Terraform. On Monday, Dmitri, who maintains the configuration, is about to run an apply and asks what will happen to that fix.

The instructions are a Claude skill, a directory of files with a `SKILL.md` at its root, and they are managed by the `anthropic_beta_skill` resource of the Anthropic Terraform provider. If someone publishes a version of the skill outside Terraform, the next apply publishes the files declared in Terraform again. A new version contains only the files declared in the resource, so the version that Dmitri's apply publishes will reflect his configuration and not the Friday upload. To carry the fix forward, he copies the change into the files that his `file` blocks declare before he applies.